`storage_not_attachable` and `storage_profile_mismatch` both describe trouble with the customer-owned Amazon S3 bucket in a Claude Admin API attach request under Enterprise Frontier Safeguards (EFS, beta). The former means that the bucket isn't activated, or that `external_storage_id` names no External Storage (Anthropic's record of your bucket) in your organization. Activate it or correct the ID, then resend; if the `message` gives another reason, contact your Anthropic account team. The latter arises because bucket and workspace need the same user profile, or none on both, and the `message` states the fix.

```python
client = anthropic.Anthropic()

storage = client.beta.organization.external_storage.activate(
    "estrg_01SDCCSbTxrXDpWc1phhtcfK"
)
```

That Python call activates the bucket.